An IT manager at a publishing house lets Claude fetch files from S3 in Slack. She permitted a single address, `s3.us-east-1.amazonaws.com`, and believes that Claude is now confined to her company's AWS account.

The address doesn't do that. In Claude Tag's federated agent access, each cloud connection has allowed hosts, but a host such as `s3.us-east-1.amazonaws.com` or `storage.googleapis.com` serves every customer of that cloud. The list limits which services Claude calls, not which accounts or projects it reaches.

Account boundaries need other controls. For an AWS role, she names her own resources in the role's policy or adds an `aws:ResourceOrgID` condition, and for S3 she can also allow only her bucket's host. For a Google Cloud identity, binding a Principal Access Boundary policy limits the reach for the permissions Google lists.